# What "unattended" means for Claude Desktop SSH time limits

A Linux host that serves Claude Desktop SSH remote sessions can carry an unattended time limit, set by root and honored for devices on Claude Desktop 6.6395.0 or later. At the limit, the remote server on the host stops and ends its Claude Code engines. The limit measures time without a connection, which differs from time without a person.

The clock begins only once the host notices that no Claude Desktop is connected to the remote server. Noticing is not instant: when a lid closes or the network drops, an SSH server with default settings takes about 5 to 16 minutes. For as long as Claude Desktop stays connected, nothing is counted, even if the device sits in an empty room. Every reconnection, including the one that happens when a device wakes, returns the count to its beginning.

A connected app can also begin new work on the host while nobody is at the device. Three cases show this:

- **Automatic messages.** A message that no person sent, such as one from another session, can start an engine again.
- **Waiting messages.** A message that had not yet been sent goes out at the next launch or reconnection.
- **Interrupted turns.** A turn is Claude's work until it finishes responding. Claude Desktop can continue an interrupted one on its own, using the session's permission mode. The exception is a turn that Claude Desktop knows was ended by the time limit; there it waits for the user.

Work started in these ways has no exemption. Once the host has again gone the length of the limit with no one connected, the limit ends it.